**Q: Tadas Antanavicius still leads the MCP Registry Working Group, doesn't he? I was going to raise a proposal with him as Lead.**

That changed on 2026-07-30. On that date Tadas Antanavicius (@tadasant, of PulseMCP) stepped down as Lead of the MCP Registry Working Group, and Radoslav Dimitrov (@rdimitrov, of Stacklok) became its sole Lead. Antanavicius did not leave the group: he remained a WG Member, and the charter lists him as a maintainer and as champion of the Server Card and `server.json` alignment work. The distinction matters for your proposal, because the charter assigns proposal prioritization within the group to the WG Leads. The group builds and maintains the official registry of Model Context Protocol servers.